Months after his code was accepted into Anthropic's claude-tag-plugins repository, a hospital IT technician named Darnell rereads his employment contract. It gives his employer rights to software he creates, and he never asked permission to contribute. He wonders whether he can let the matter rest.

Under the claude-tag-plugins Individual Contributor License Agreement v2.2, he agreed to speak up. Section 8 ("Notification") reads: "You agree to notify the Company of any facts or circumstances of which you become aware that would make these representations inaccurate in any respect." The Company is Anthropic, PBC.

Representations are the statements a contributor makes in the agreement. In Section 4, a contributor whose employer has such rights represents having the employer's permission, its waiver, or a separate Corporate CLA between the employer and Anthropic. Darnell has none of these, so Section 8 has him notify Anthropic, PBC of what he found.